Six skills divide up the Threads analytics work in one Claude marketplace plugin. Account reviews go to `threads-account-audit`, API access to `threads-api-readiness`, and aggregate audience breakdowns to `threads-audience-demographics`. Organic tests belong to `threads-content-experiments`, the question of meaningful conversation to `threads-conversation-quality`, and the question of where users found content to `threads-discovery-sources`. The plugin that includes all six is Threads Insights - Automations.app.